**Our reviewers keep asking to see the contract Claude was given for each eval case. What exactly should my runner write so the PDF appears in the hill-climbing report?**

Have the runner add an `attachments` list to that case's row in `results.jsonl`, the per-case results file of the `/claude-api hillclimb` loop:

```json
"attachments": [{"kind":"pdf","ref":"baseline/inputs/case_3.pdf","alt":"source doc"}]
```

Here `kind` gives the artifact type, `ref` gives the path to the file relative to the flow root, and `alt` describes it. With the full viewer, the PDF renders above the first user turn of the transcript. The lite report doesn't render artifacts, so its readers open the referenced path themselves.